An administrator at a consulting firm pushed a `prependPlugins` list without `sec-default@builtin` through server-managed settings. A consultant opens Claude Code right away and reports that his mod's hooks are still being skipped.

Mods are plugins that run code inside Claude Code, and `sec-default@builtin` is the built-in guard that passes over some of a user's hooks by default. When a list without the guard arrives through server-managed settings, the guard stays loaded until the server confirms the settings for the session, which can explain what he saw.

To verify on a machine running Claude Code v2.1.299 or later, the administrator opens `/plugin` in a session there and checks that the note about hooks that do not run is gone. The same check confirms the other fix, installing the mod so that it counts as the organization's own. Removing the guard drops all of it, and its options stop applying.